The launch-review skill in Anthropic's product-legal plugin (claude-for-legal repository) gives Claude a five-field template for each framework category. A category that doesn't apply is skipped with a one-line reason and no padding.

```markdown
### [N]. [Category]

**Checked:** [what you looked at]
**Finding:** [Clear | Needs work | Blocker | Skipped]
**Detail:** [what the issue is, if any — specific to the PRD, not generic]
**Calibration:** [per the config CLAUDE.md — this is usually an FYI / usually needs X / usually blocks]
**Action:** [what has to happen, who owns it, by when]
```

PRD means the product requirements document under review, and the config CLAUDE.md holds the team's risk calibration.